**Delete Connector Request Block** is a beta endpoint in the Connectors API of the Claude API, called as `DELETE /v1/organizations/connector_request_blocks/{directory_connector_id}`. It removes the organization's Connector Request Block for a single directory connector, meaning a connector that has a listing in the connector directory. Once the block is gone, members of the organization can ask for that connector again. The Connectors API is offered to Claude Enterprise organizations only, and not to Claude Platform (Claude Console) organizations or to organizations with HIPAA readiness enabled.